The owner of a small bakery has never written a line of code. He keeps wishing for a simple calculator that scales his recipes up or down, one his two part-time staff could use as well, but hiring a developer for something so small makes no sense.

Claude artifacts are built for this kind of request. An artifact is a shareable app, tool or game that Claude creates from a description given in conversation. Anthropic's wording is that artifacts "turn anyone into an app creator—no coding needed." The baker's whole job is to tell Claude his idea in ordinary language: what the calculator should take in and what it should show. Once the artifact exists, he can share it so that his staff can view it.